After inheriting a research assistant agent from a colleague who moved teams, a data engineer wants to know how many times its definition has been revised. Her colleague used to paste old prompts into a shared notes file, which stopped being updated months ago.

She does not need the notes file to find the revisions. In Claude Managed Agents, each update to an agent produces a new version, and every historical version stays queryable. The Python SDK lists them with `client.beta.agents.versions.list`, which takes the agent's ID as the keyword argument `agent_id` and returns the versions in the response's `.data`.

```python
from anthropic import Anthropic

client = Anthropic()

versions = client.beta.agents.versions.list(agent_id=agent.id)
print(f"agent has {len(versions.data)} versions")
```

The `agent` variable is the agent object, which she can find with `client.beta.agents.list(limit=5)` or fetch by ID with `client.beta.agents.retrieve`.